A byte-level diff of two Claude API requests flags more than the API cares about. It may show a trailing newline trimmed from a text block, a blank text block removed, keys in another order, `1.0` where `1` stood, or a plain string rewritten as a single text block holding the same text. Leading whitespace is treated the same way as trailing whitespace. None of these differences invalidates a replayed thinking block, because the preserved-thinking prefix check, which looks for edits earlier in the conversation, ignores them.